`ConversationResetMessage` is a dataclass that version 0.2.137 of the Claude Agent SDK for Python added to surface the CLI's `conversation_reset` frame. It lets an application detect when `/clear` or another transcript-discarding flow resets the conversation mid-session. Its fields are `new_conversation_id`, `uuid` and `session_id`. The addition widened the `Message` union, so code that matches messages exhaustively with `assert_never` needs updating.

```python
if isinstance(msg, ConversationResetMessage):
    print(msg.new_conversation_id)
```